**Q: If I tell Claude "Compare these 5 companies and tell me which is best," how do I verify the answer it gives me?**

With that prompt you can't. It produces a black-box analysis, meaning you are unable to verify the underlying data or logic. Break the financial analysis into discrete steps instead:

"Let's analyze these companies step by step. First, pull their P/E ratios. Show me the results before proceeding to the next metric."

Each step becomes a checkpoint where you can verify data accuracy, check calculations and adjust methodology, so problems don't surface only in the final results. You also get to follow Claude's reasoning at each stage. The approach is particularly valuable when you work with multiple data sources or when calculations build on each other.